**Reviewer says my token-based calls are missing a header. Are they?**

*PR comment: "add `anthropic-user-profile-id`". These Claude API calls authenticate with the customer's OAuth access token through linked billing. Who's right?*

You are. In linked billing, a beta feature of Claude Platform that lets a customer's Claude organization pay for your app's requests, a call made with the customer's access token works without that header. If you add it anyway, it may name only that same customer's user profile. Naming a different profile returns a `400 invalid_request_error` that carries no error code.

The token has a second limit for your reviewer to watch: it can't be combined with `bill_to: "self"`, which fails with the same 400. Requests that you pay for go out as your operator service account, the service account that operates your OAuth app.